Under a limited network policy, an Anthropic Cloud environment can be allowed to reach public package registries such as PyPI and npm even when they are not among the domains in `allowed_hosts`; the flag for that is `allow_package_managers`. Outbound access to the MCP server endpoints configured on the agent, again beyond `allowed_hosts`, is governed by `allow_mcp_servers`. Terraform reads both Booleans from the limited networking block of `anthropic_beta_environment`, a data source in Anthropic's public beta provider.